**Status `200` doesn't prove a streamed reply finished**

Code that streams customer-billed replies from the Claude API has to watch the stream's contents for billing failures. On `/v1/chat/completions`, the sign is a final `data:` line carrying an OpenAI error object with `billing_error` in `error.code`, and `[DONE]` never comes. On `/v1/messages`, it's an `error` event of `error.type` `billing_error`, which slips past the SDK's `402` class (`PaymentRequiredError` in the Python SDK). Under Claude Platform OAuth linked billing (beta), that event's `error.details.error_code` reads `linked_organization_billing_unavailable`.